Skills in Claude Managed Agents (beta) depend on the `read` tool, so a session that has skills can't have its whole tool list emptied. A session create request that tries this is rejected with a 400 error. When the session's effective `skills` is empty, that restriction doesn't apply, and either `null` or `[]` clears the list. The field in question is `tools` within the `agent_with_overrides` object.